**Q: A teammate told me to "just run /write-spec" for my next feature doc. I'm new to all this. What is it, and where does it come from?**

`/write-spec` is a skill in the Product Management plugin for Claude Cowork, where it ships alongside other spec-writing skills. It interviews you, the product manager, about a problem statement and then drafts a structured PRD (product requirements document) divided into sections. The skill is already set up to ask about the problem first, so it gives you a starting point without your having to design that flow. To use it, add the Product Management plugin in Cowork. If your admin manages plugins and this one isn't available yet, you can skip it and ask for the interview and the draft in a plain prompt.